Tom Pryor, Head of Product at the education company ClassDojo, addressed accuracy as a reason for selecting Claude in Anthropic's case study. "We can't have hallucinations and factually wrong output—especially in areas like math, where precision is non-negotiable," he said. Pryor reported that Claude, whose version the study does not name, generated materials that aligned with teaching standards and created accurate assessments that teachers could actually use.